**How do I point an existing workspace at an external key with the Admin API, and will my usual API key do?**

Send `POST /v1/organizations/workspaces/{workspace_id}` with `external_key_id`. For a new workspace, the same field goes on `POST /v1/organizations/workspaces`. The key itself is created with `POST /v1/organizations/external_keys` and changed with `POST /v1/organizations/external_keys/{external_key_id}`.

By default your API key won't do. All four requests affect how your data is protected, so a Claude Console organization counts them as sensitive actions and expects a short-lived access token with the `org:admin` scope. An API key gets a 403 with `api_key_sensitive_actions_disabled`, unless an admin has turned on **Allow API keys to perform sensitive actions** in the Claude Console.